**Which values are required and which are optional when I hand a Terraform-managed agent over to code that creates Managed Agents sessions?**

Two values are required: the agent's `id` and the `environment_id`. A session needs both, so declare Terraform outputs for them in the configuration that uses the Anthropic provider.

A session can also name three more things, which you output the same way if you use them:

- the agent's `version`
- the `vault_ids`
- any memory stores to mount, given as `resources`

Outputs are the handoff because sessions aren't resources in the Anthropic Terraform provider. Your code reads the values and creates the session itself.